Which arguments change between the opening call and the follow-ups? A chess-coaching app's developer copied the first request for later moves, swapped one field, and got a 400.

The app uses message threads, the Messages API beta that stores a conversation server-side. When Python code sends `thread` itself, the create and continue forms differ in three places: `thread`, `system` and `messages`.

```python
# create
client.beta.messages.create(
    model="claude-opus-5-6", max_tokens=16000, cache_control={"type": "ephemeral"},
    system=SYSTEM,
    messages=history + new_messages,
    thread={"type": "create"},
    betas=["message-threads-2026-08-12"],
)
# continue
client.beta.messages.create(
    model="claude-opus-5-6", max_tokens=16000, cache_control={"type": "ephemeral"},
    messages=new_messages,
    thread={"type": "continue", "previous_message_id": previous_id},
    betas=["message-threads-2026-08-12"],
)
```

Here `history` is the app's own copy of the conversation and `previous_id` is the latest response `id`. A continue request carries neither `system` nor `tools`; sending either, even as `null`, is a 400. The fixed fields stay identical in both forms: here `model`, `max_tokens` and `cache_control`.